A sales engineer is rehearsing a live browser demonstration of sending Zoom chat messages. In each rehearsal she copies a long string out of the address bar and pastes it into a terminal, and twice she has missed a character and had to start over.

For browser demos of the Zoom Team Chat API, the OAuth setup example in the partner-built Zoom plugin (anthropics/knowledge-work-plugins repository) recommends an in-app web flow. This pattern keeps the whole OAuth flow inside the app, and the stated reason is to avoid manual copy/paste mistakes. The user clicks **Connect Zoom User** in the app's interface, the backend supplies the authorize URL, and the browser goes to the Zoom consent screen. The app's callback route then exchanges the returned `code`, and the callback page stores the token and redirects back to the app. She no longer moves the value by hand.